**Third-party marketplace plugins in Claude Code**

Plugins from third-party marketplaces behave differently since Claude Code 2.1.340. Most edits to a plugin's marketplace listing reach a user only with a new version or a reinstall. A second change in that release concerns downloading: a plugin download fails when git can't apply an address rewrite, the `insteadOf` setting, from the user's git template.